A build engineer at a video game studio, Tomasz, has a practical problem. The studio's build tools and internal services all live on the company network, and he wants Claude Code to do its work right next to them rather than somewhere far away.

Self-hosted environments, which Anthropic released in public beta for Claude Code on Aug 6, 2026, address where the work happens. With this option, sessions run on infrastructure the organization owns rather than on Anthropic's infrastructure. They sit inside the organization's network, close to its internal services, its toolchains, and its security controls. That placement is what Tomasz is after. His studio would need a Team or Enterprise plan, and someone would open Manage self-hosted environments in admin settings to set it up. Anthropic notes that self-hosting needs a team to own setup and upkeep.